`"user_rejected"` is a `category` value of Claude Code's OpenTelemetry event `claude_code.safety_event`. It means that someone declined or dismissed a permission prompt that either had no category (no `category` value names its check) or was required only by a hook. It also applies when a `canUseTool` callback or a `--permission-prompt-tool` tool denied such a prompt. The detail attribute, `decision_source`, records who or what decided. Safety events come only from Claude Code v2.1.307 through v2.1.311; v2.1.312 and later don't send them.